**Team plan Owner here. How do I allow R and package installs for Claude Science in the cloud, and how would I shut installs off later?**

Both are handled in **Organization settings > Capabilities**, which an Owner manages on Claude Team and Enterprise plans.

To let Claude use R or install packages in the cloud, turn on **Allow network egress**. Then look at **Domain allowlist**: if it's set to **None**, switch it to **Package managers only**.

Blocking cloud package installs takes two conditions. Set **Domain allowlist** to **None**, and make sure no package sites appear in **Additional allowed domains**.